Late on a release day, a mobile developer named Aiko asked Claude in Slack to look into a crash report. The reply in the thread read: "Session failed to start: the session container never connected — please try again". She expected the work to begin eventually, as it does with a queued request.

It won't begin by itself. In Claude Tag, where Claude responds to `@Claude` mentions in Slack, this message means the session didn't start at all. That differs from the capacity message, which says a session exists and is waiting its turn. The failure is usually temporary.

Aiko should mention Claude in the same thread, which retries the start. If the session fails to start a second time, she should ask an admin, meaning whoever manages her organization's Claude account at claude.ai.